**Questions about caching and replays on message threads**

Message threads are a beta feature of the Claude Messages API, turned on with the `message-threads-2026-08-12` header. After a create request uploads the conversation, continue requests send only the new messages.

*The server already has my conversation. Is it cached?*
No. A thread adds no prompt caching by itself. Caching behaves as it would without `thread`, and choosing the `cache_control` breakpoints remains your job.

*I marked the last message block on the create request. Does that cover later turns?*
That breakpoint writes the cache on the create request. Getting each subsequent turn into the cache requires a breakpoint on every request.

*What if one request goes out with no breakpoint?*
It might still read part of the conversation from the cache.

*How many breakpoints fit on a request?*
Four at most when the request has `thread`. A top-level `cache_control` uses one. Breakpoints that the create request put on `system` and `tools` are counted again on every continue request, while those on earlier stored messages are not counted. Going one over returns a 400 error with the code `thread_unsupported_request`.

*My continue request has only two breakpoints and was rejected. Why?*
Check the create request. If it placed three breakpoints on `system` and `tools`, the total is five.

*What happens to breakpoints when the SDK thread helper recovers a lost thread?*
When a continue request returns `thread_not_found`, the helper sends one replay by itself, a create request with the full conversation, and omits the `cache_control` breakpoints from earlier turns.

*Does the helper clean up everything else in that replay?*
Not necessarily. The replay can contain a response that stopped with `schema_enforcement_failed`, a stop that can occur on models later than Claude 5.5 when output doesn't match a schema. If the helper's params end with that `assistant` message, remove it from `messages` before creating the new thread.